**Where to copy the UUID for a Claude encryption key**

Two pages offer the identifier that a Google Cloud KMS key creator needs during Claude's customer-managed encryption key (CMEK) setup. Users of claude.ai open **Organization settings** and then **Organization and access**, while Claude Console users open the **Organization** page in settings. The value to pass along is the bare UUID, with no `org_` in front of it. That UUID is the Anthropic organization ID.